# Worked Example: Replacing an `rm -rf` Check with a Prompt Hook

The hook migration guide in the plugin-dev toolkit (anthropics/claude-plugins-official) walks through a Claude Code plugin hook that screens Bash commands. The starting point is a command hook, meaning a hook that runs a script, here `validate-bash.sh`:

```bash
#!/bin/bash
input=$(cat)
command=$(echo "$input" | jq -r '.tool_input.command')

# Hard-coded validation logic
if [[ "$command" == *"rm -rf"* ]]; then
  echo "Dangerous command detected" >&2
  exit 2
fi
```

The script takes the hook input from stdin, pulls out the command with jq, and rejects it by printing to stderr and running `exit 2`. Its weakness is the literal match. Writing `rm -fr` or `rm -r -f` slips past it, and so do other dangerous commands such as `dd` and `mkfs`. It has no awareness of context, and maintaining it takes bash scripting knowledge.

The replacement is a prompt hook, in which an LLM evaluates written criteria:

```json
{
  "PreToolUse": [
    {
      "matcher": "Bash",
      "hooks": [
        {
          "type": "prompt",
          "prompt": "Command: $TOOL_INPUT.command. Analyze for: 1) Destructive operations (rm -rf, dd, mkfs, etc) 2) Privilege escalation (sudo) 3) Network operations without user consent. Return 'approve' or 'deny' with explanation.",
          "timeout": 15
        }
      ]
    }
  ]
}
```

The scope has grown from one string to three categories: destructive operations, privilege escalation and network operations without user consent. According to the guide, this version catches all variations and patterns, grasps intent rather than literal strings, and makes context-aware decisions. It needs no script file, accepts new criteria easily, and explains a denial in natural language.